The admin settings in claude.ai do not show every file that a key can retrieve through the Plugins API for Claude Enterprise organizations. Files of plugins that members keep in their personal marketplaces are downloadable, hidden ones included. The Compliance API Activity Feed can log the downloads but is not certain to, so a missing entry does not prove that none happened. Each of `read:plugins`, `read:org_audit` and `read:compliance_org_data` gives a key this ability.